A bakery owner in France had referred only two friends to Claude by May 26, 2025. He assumed that the prizes would go to the people with the longest lists of invitations, announced on a single day at the end.

The Claude 4 Invite Sweepstakes, Anthropic's referral promotion, worked differently. Its Official Rules provided for a random drawing from among all eligible entries received, with no ranking of top referrers. Anthropic was to select 5 winners every day for 10 days, starting on or about May 27, 2025, which fell before the entry period closed on June 4, 2025 at 9am ET. Provided he was eligible and both friends had opened first-time Claude.ai accounts through his referral link and messaged Claude, his two entries were in the pool. Potential winners were notified by email.